**A second Claude as a check on bash commands**

Whether an action deserves its own typed, dedicated tool should be re-evaluated continually, Anthropic argued in its April 2, 2026 article on agent harness design. Its example was a security boundary around bash, in which another Claude reads each command string and judges its safety. That approach can limit how many dedicated tools are needed, though the article restricted it to tasks where users trust the general direction and said certain high-stakes actions can still justify dedicated tools. The feature, in research mode at publication, is Claude Code's auto-mode.